When a session starts in Claude Managed Agents, skills kept in a GitHub repository are discovered at that moment. A developer arranging a repository for this purpose therefore has to know where the platform looks. It looks at the top level of the repository, in a directory named `skills` within `.claude`, which gives the root path `.claude/skills`.